**After the pilot: expanding Claude to more departments**

*Our Claude pilot went well. I figured we lock the settings as they are and add more people?*

Revisit them instead. In Phase 2, Expansion, admins review the governance posture (how freely skills and plugins are shared) using pilot evidence, and most organizations loosen it here. This phase starts the skill flywheel, in which personal expertise becomes organizational capability.

Admins also open access to the next wave of departments and onboard their champions, clear the next tier of connectors through security, and watch spend patterns, adjusting controls as needed. They set up self-service resources and a tiered support path: champion → program team → Anthropic.

Champions run a skills workshop for their department, promote the best team-built skills into the department plugin, and share wins across departments.